A session thread is the place where one agent of a Claude Managed Agents workflow run (beta) does its work. A workflow run executes a program, the workflow, that runs many agents and combines what they return. Every agent gets a thread of its own, and the server creates threads as the workflow needs them. The prompt that the agent works on was written by the workflow program.